"How to get to production faster with Claude Managed Agents" was a session at Code w/ Claude 2026. It covered the fundamentals of building and deploying a production-grade agent at scale, and it featured industry leaders speaking on the future of agentic infrastructure. The product named in its title, Managed Agents, is part of the Claude Platform.